**Worked example: rewriting the description of privacy-legal**

Suppose a contributor to anthropics/claude-for-legal, a Claude Code plugin marketplace, wants a new description for the first-party plugin privacy-legal. Two files are involved. The plugin's own manifest, `.claude-plugin/plugin.json` inside its directory, records name, version, description and author. The marketplace manifest at the repository root, `.claude-plugin/marketplace.json`, has one entry per plugin. The rest of the plugin directory (`.mcp.json`, the `CLAUDE.md` template, `README.md`, `skills/`, `agents/`, `hooks/hooks.json`) is unaffected.

First, the contributor edits both manifests. For first-party plugins, `name`, `description` and `author` should match field for field, so a description changed in one file must be changed in the other.

Next comes a pass over the marketplace invariants, the rules numbered I1–I11 that `claude-plugins-official` layers on top of the schema check and that apply in claude-for-legal too:

- The new text has to be 10–2000 characters long, without leading or trailing whitespace (I3).
- Neither `name` nor `description` may hide Unicode such as zero-width characters or bidi controls (I10).
- The name `privacy-legal` fits `^[a-z0-9][a-z0-9-]{1,63}$` (I11), and no other plugin may share it (I2).
- A vendored `source`, written as `"./<dir>"`, has to point at a directory containing `.claude-plugin/plugin.json` (I8), and a `source` path or URL may contain no shell metacharacters or `..` (I9).

Finally, the contributor may notice that `plugins[]` is not in case-insensitive alphabetical order by name, as I1 says it should be. That is a known warning, because the array follows a curated display order. The repository's guidance tells anyone adding a plugin to ask before re-sorting the whole array.